Kwame is writing the sign-up step for an internal engineering assistant on Claude Managed Agents. Each new user gets a place for their tokens, and he wants to recognise it later in the Console and match it to a row in his users table.

That place is a vault, a per-user container of credentials, and two arguments cover both wishes. In the Python SDK:

```python
from anthropic import Anthropic

client = Anthropic()
vault = client.beta.vaults.create(
    display_name="Cookbook demo user",
    metadata={"internal_user_id": "u_demo_001", "team": "engineering"},
)
print(f"vault: {vault.id}")
```

The `display_name` is the label that shows up in the Console. The `metadata` dict is where an internal user ID typically goes, so the vault can be mapped back to a record in Kwame's own database; here it also carries a team name. The returned `vault.id` is what he uses afterwards to attach credentials and to reference the vault on sessions.